**SEP-2575: stateless-first by default**

SEP-2575, "Make MCP Stateless", is a Final Standards Track proposal for the Model Context Protocol (MCP), created 2025-06-18. Its primary design decision is to remove the mandatory initialization handshake and make stateless interaction the default. The choice follows a "pay as you go" principle, under which the overhead of stateful, long-lived connections is added only where it is actually required. The result is lower implementation complexity for common use cases, straightforward horizontal scaling and better resilience, because any server instance can handle any request. The current MCP specification remains authoritative over this historical record.